**Clicks from Claude miss on a HiDPI display**

*I've scaled Claude's coordinates back to full screenshot size correctly, I'm sure of it. Clicks still land in the wrong place on my high-density monitor. What am I missing?*

Probably the display scale factor. On HiDPI displays, screenshot pixels can differ from logical coordinates, the units in which you act on the screen. When they differ, mapping Claude's coordinates back to screenshot pixels leaves one more step: divide by the scale factor. In Python, with example values:

```python
rel_x, rel_y = 0.5, 0.25  # Claude's point divided by the resized dimensions
screenshot_w, screenshot_h = 2880, 1800
scale_factor = 2

click_x = rel_x * screenshot_w / scale_factor  # 720.0
click_y = rel_y * screenshot_h / scale_factor  # 225.0
```

Substitute your display's real dimensions and factor. The division applies only where screenshot pixels and logical coordinates differ.